**The Workflow ToolUseBlock in the Python Agent SDK**

A `ToolUseBlock` whose `name` is `"Workflow"` marks the moment Claude launches a Claude Code dynamic workflow. It appears in the `content` of an `AssistantMessage` on the `query()` stream. The JavaScript orchestration script Claude generated is in the block's input under the `"script"` key. Use `claude-agent-sdk` 0.2.90 or later, with `"Workflow"` in `allowed_tools`.

```python
async for msg in query(prompt=prompt, options=options):
    if isinstance(msg, AssistantMessage):
        for block in msg.content:
            if isinstance(block, ToolUseBlock) and block.name == "Workflow":
                script = block.input.get("script", "")
```